**What the MCPToolset pattern adds over `mcp-client-2025-04-04`**

MCPToolset is the tool configuration object that Claude's beta MCP connector uses under the header `mcp-client-2025-11-20`. It is more flexible than the `tool_configuration` block of the deprecated `mcp-client-2025-04-04` version, supporting allowlisting, denylisting and per-tool configuration of a remote Model Context Protocol server's tools. An allowlist turns everything off in `default_config` and enables named tools in `configs`:

```json
{
  "type": "mcp_toolset",
  "mcp_server_name": "example-mcp",
  "default_config": { "enabled": false },
  "configs": {
    "tool1": { "enabled": true },
    "tool2": { "enabled": true }
  }
}
```